**Half an answer has streamed, then a refusal arrives. What happens to that half?**

*Our chat UI renders text as it comes in. I'm curious how the Claude SDK's client-side fallback treats the part that was already produced.*

It depends on the refusal. When the refusal allows it, the client-side fallback middleware (beta) asks the fallback model to continue the partial output, and that model's events are added to the open stream after a `fallback` block that marks the handover.

The API can reject a retry in that continuation form. If it does, the middleware sends the retry once without it. A continuation is therefore the preferred form and not a guarantee.

One precondition holds in every SDK that has the middleware: a streamed refusal that arrives partway through with no credit token isn't retried, and your code receives it.